**I gather dreams aren't HIPAA eligible. That's just because they're in research preview, right, and the rest of Managed Agents is fine?**

The first half is right: dreams, the Claude Managed Agents jobs that reorganize a memory store using past session transcripts, are not eligible for HIPAA. The second half is mistaken. The ineligibility isn't limited to dreams, because it applies to all Managed Agents sub-features. Leaving dreams out of a Managed Agents design therefore doesn't make the remainder HIPAA eligible. The applicable endpoints for this status on the Claude API are `/v1/agents`, `/v1/sessions` and `/v1/environments`.